**Discovering which tools an MCP server offers**

Before your application's server can give Claude a set of tools from a Model Context Protocol (MCP) server, it needs to learn what those tools are. The MCP client, which bridges your server and the MCP server, asks the question, and the answer lists all the functionality available. The question travels from client to server as a `ListToolsRequest`; the full list returns from server to client as a `ListToolsResult`.